# Reading an event stream as a set of obligations

One way to understand a client for async tools is to ask what each incoming event requires of it. Async tools, in the Claude Managed Agents beta (header `managed-agents-2026-04-01`), let a custom tool run on the client's side while the conversation in the same session continues. A basic Python client reads events from `client.beta.sessions.events.stream(session_id)` and reacts to four types.

| Event type | What the client does |
|---|---|
| `agent.custom_tool_use` | Starts the tool in the background |
| `agent.message` | Prints each block in `event.content` whose type is `text` |
| `session.status_idle` | Examines `event.stop_reason.type` |
| `session.status_terminated` | Leaves the loop |

The first row creates a debt. Once the agent has called a tool, the call stays open until the client answers with a `user.custom_tool_result`, and a failed run must be answered too, with `is_error` set to `True`. Between the call and the answer, the client is free to send a `user.message` with another request, such as a draft of a release note.

The third row is where that debt becomes visible. An idle event with the stop reason `requires_action` says that a call is waiting on the client, so it is a reason to go on reading:

```python
case "session.status_idle":
    if event.stop_reason.type != "requires_action":
        print(f"Session idle: {event.stop_reason.type}")
        break
```

A completed turn prints `Session idle: end_turn`. The agent's messages come before that line, and their wording and order vary between runs.

A loop this small suits one tool call on `always_allow`, in a session with no budget and no other call pending on the client.